**A custom worktree location is rejected**

Dmitri, a build engineer, wrote a hook so that Claude Code creates extra git working copies on a faster disk. For convenience his project contains a symlink to that disk, and the hook prints a path that passes through the link. After he updated, Claude Code declined to enter the new working copy.

The hook is a `WorktreeCreate` hook, and the refusal comes from the EnterWorktree tool. Claude Code 2.1.325 (November 13, 2026) changed EnterWorktree to refuse a `WorktreeCreate` hook path that goes through a symlink inside the project. The fix is in the hook's output: have it print the real path of the worktree. Dmitri resolves the link in his script so that the printed path points straight at the folder on the fast disk.